If several MCP servers in a local Claude Code session have failed or are waiting on authentication, one command retries all of them: `/mcp reconnect`, entered without a server name. You can send it from a phone or browser through Remote Control, along with the `/mcp` subcommands `enable` and `disable`. All three accept remote input only for a session running in an interactive terminal.